**How to review changes in Claude Code with `/code-review`**

These steps apply to Claude Code 2.1.223 (August 6, 2026), the release that made `/review` an alias of `/code-review`.

1. Look at the change first with `/diff`. Version 2.1.222 (August 4, 2026) switched that view to raw git blob content, so diff drivers and textconv filters configured in the workspace are ignored. The same switch covered the Remote Control workspace diff and file-edit diffs in Claude Code on the web sessions.

2. Review the current diff at a chosen effort level:

```
/code-review high
```

3. To review a pull request, use the form `/code-review <level> <pr#>`:

```
/code-review high 482
```

4. Run `/code-review` with no level to repeat the level you typed last, a behavior that arrived in 2.1.223. After step 3, a bare `/code-review` reuses `high` until you type another level.

5. For a deep review that runs in the cloud, use:

```
/code-review ultra
```

6. If you are working in a cloud session and want to carry on locally, follow the `/teleport` hint that 2.1.223 added to cloud sessions. It shows this command:

```
claude --teleport <session id>
```

One similar name can mislead. The ultraplan feature was removed in 2.1.222, while `/code-review ultra` is a review option that 2.1.223 listed two days later.